**Which key do I need to delete an RBAC group's Claude Code settings?**

Use an organization-level Admin API key that carries the `write:claude_code_managed_settings` scope. That is the credential accepted by `DELETE /v1/organizations/claude_code/managed_settings/rbac_groups/{rbac_group_id}`, the endpoint that deletes an RBAC Group's Claude Code managed settings. The key can be sent as a bearer token, for example with this curl option:

```bash
-H "Authorization: Bearer $ANTHROPIC_API_KEY"
```

The right key is one of several requirements. The Claude Code Managed Settings API is in beta and limited to Claude Enterprise organizations, and each request must also carry `anthropic-beta: ce-claude-code-managed-settings-2026-10-06`.